**Q: Starting a blank PDF in pdf-lib: am I right that an A4 page is `addPage([595, 842])`? And how do fonts get in?**

You're right. The pdf skill reference in the research agent of anthropics/claude-agent-sdk-demos marks `[595, 842]` as A4 size. Its from-scratch example with pdf-lib, the JavaScript PDF library, begins like this inside an async function:

```javascript
import { PDFDocument, rgb, StandardFonts } from 'pdf-lib';

async function createPDF() {
    const pdfDoc = await PDFDocument.create();
    const helveticaFont = await pdfDoc.embedFont(StandardFonts.Helvetica);
    const helveticaBold = await pdfDoc.embedFont(StandardFonts.HelveticaBold);
    const page = pdfDoc.addPage([595, 842]); // A4 size
    const { width, height } = page.getSize();
}
```

`PDFDocument.create()` makes the new document. Fonts come in through `embedFont`, here with `StandardFonts.Helvetica` and `StandardFonts.HelveticaBold`. The page's `width` and `height` are read from `page.getSize()`.